**Q: Full tool list for the Jasper plugin in Claude?**

The Jasper plugin for Claude provides 12 tools, shown on its Claude Marketplace page in this order:

1. `generate-content`
2. `get-jasper-agents`
3. `get-jasper-audiences`
4. `get-jasper-brand-voices`
5. `get-jasper-style-guides`
6. `run-jasper-agent`
7. `search-knowledge-base`
8. `upload-attachment`
9. `get-jasper-geo-analyses`
10. `get-jasper-geo-run`
11. `get-jasper-geo-recommendations`
12. `get-jasper-geo-trends`

Eight of the names begin with `get-jasper-`, and four of those eight continue with `geo-`. The remaining four tools are `generate-content`, `run-jasper-agent`, `search-knowledge-base` and `upload-attachment`. Jasper is the plugin whose listing says it brings brand voices, audiences, style guides, knowledge and product details into Claude.